# Four executor habits that work in a demo and break later

These mistakes concern hand-written executors for the browser use tool (`browser_toolset_20260801`), where the application runs each call against its own browser. Behavior is described for `claude-opus-5-5`.

**Letting screenshot size drift.** No width or height is declared in the toolset, so the model deduces the viewport from the images it receives. Return one size consistently. The frame is the rendered page alone, with its origin in the top-left corner.

**Treating a zoomed image as a new frame.** After `zoom`, it is tempting to translate the next click out of the enlarged picture. That translation is wrong. The `region` and every coordinate that follows are expressed in full-viewport pixels.

**Counting on the API to shrink images.** Toolset images are never downscaled for you. A screenshot or zoom image above the model's image size limits is rejected, and a short test may not reveal the second threshold: past 20 images in a request, a stricter per-image limit takes over. Resize before returning the image, then multiply incoming coordinates by the inverse of your factor. A factor of 0.5 means doubling them.

**Assuming every reference is live.** `read_page` labels elements, as in `link "Pricing" [ref_5]`, and those labels come back as targets or as the `ref` parameter of `read_page` to read one container's subtree. (On large pages, `filter: "interactive"` is the other way to narrow a read.) The API cannot tell when a reference has gone stale or never existed, so the executor must check and return an error result, for example:

```text
Error: ref_3 is stale or not found on the current page. Re-read the page to get fresh references.
```

The model responds by reading the page again.